HIPAA eligibility doesn't extend to any part of Claude Managed Agents (beta). The not-eligible status applies to all Managed Agents sub-features, so session threads, the threads that individual agents use in a multiagent session, share it. Three endpoints fall under this data handling status: `/v1/agents`, `/v1/sessions`, and `/v1/environments`.